`mcp-client-2026-09-15` comes with two obligations for multi-turn code that uses Claude's MCP connector (beta) and wants a remote server's tool list pinned. First, it replaces `mcp-client-2025-11-20` and must be sent on every request. Second, each assistant message goes back unchanged, including its `mcp_tool_listing` blocks. The beta is on the Claude API and Claude Models on Google Cloud (Anthropic managed). A Python call looks like this:

```python
client.beta.messages.create(
    model="claude-opus-5-6", max_tokens=1024,
    betas=["mcp-client-2026-09-15"],
    mcp_servers=[{"type": "url", "url": "https://example/sse", "name": "example-mcp"}],
    tools=[{"type": "mcp_toolset", "mcp_server_name": "example-mcp"}],
    messages=[...],
)
```